A brief companion to the Operations Command Center dashboard can only link to that dashboard once it has been published, which is why the short Operations page is rendered afterwards. It is saved as `operations-short-<site>-<day>.html` and stands apart from the dashboard without ever taking its place. A failed self-check leaves no file, and Claude reports that in its reply. The `morning-plant-pulse` skill in Claude for Manufacturing generates the page with `render_short.py`:

```
python3 -I <this skill's folder>/scripts/render_short.py --out pulse-output [--full-page-url <url>]
```